**What's the right mental model for sessions versus events in Claude Managed Agents? Which one actually makes things run?**

Events do. In Claude Managed Agents (beta), the session behaves as a state machine that tracks progress, and the events sent to it drive the execution. A session references an agent and an environment and keeps conversation history across multiple interactions, but its existence alone starts no work. That split explains the two-step lifecycle: you create the session, then send a user event, such as a `user.message`, to get the agent going. You can merge the two steps by passing `initial_events` in the create request, in which case the events are processed in order and a non-empty list starts the agent loop in the same call.